Product descriptions for a handmade ceramics marketplace are generated through the Claude API, and the only judge of quality is the editor's eye. The developer is curious what cheaper effort settings would produce and cost, but has no pass/fail test to run.

An effort sweep, which runs the same tasks at several effort settings, is still worth doing as a cost-only run. It uses the same matrix of configurations that a full sweep would, minus the pass-rate column. For each task, the report lays the outputs from each effort setting side by side, which is what the editor needs in order to judge quality personally.

The report should state plainly that it ran in cost-only mode, and no grader should be made up to fill the missing column. Effort is a tradeoff lever, so without an outcome check the change itself stays an unapplied proposal.